Covering for a colleague on leave, an attorney at a hospital supplier opens the preparation file for an unsent letter to a vendor. He finds nothing about bargaining power or privilege and needs to know whether those questions were never reached or deliberately passed over.

Files written by the `/demand-intake` skill, part of the litigation-legal plugin in Anthropic's claude-for-legal repository, record that choice. The skill's strategic block is the set of questions asked for material demands, and when a user declines it the intake file shows:

```yaml
strategic_block: skipped        # answered | partial | skipped
skipped_reason: string | null   # captured if user provided one
```

The first field takes `answered`, `partial` or `skipped`. The second holds the user's reason if one was given and is null otherwise. A null therefore tells him that his colleague skipped without giving a reason.